# A conversation about a tool runner that stops early

*Two engineers discuss an agent built on the Claude SDK's tool runner.*

**Junior:** Our agent runs on `claude-sonnet-5-6`, and I want long turns to survive a pause. Can it use Resumable Messages?

**Senior:** Yes, that model supports the beta, whose header is `resumption-2026-10-08`. So do `claude-sonnet-5-5`, `claude-sonnet-5` and `claude-haiku-5-5`; `claude-opus-5-6`, `claude-opus-5-5`, `claude-opus-5` and `claude-opus-4-8`; `claude-fable-5-2`, `claude-fable-5-1` and `claude-fable-5`; and `claude-mythos-5-2`, `claude-mythos-5-1` and `claude-mythos-5`.

**Junior:** Where does the setting go?

**Senior:** Pass `resumption` to the SDK's beta Messages methods.

**Junior:** I tried that, and the runner still quit mid-turn.

**Senior:** Enabling the feature and resuming are separate things. Unless the SDK resumes automatically, a tool runner stops at `max_tokens` or at the server timeout. With automatic resuming, the tool runner continues the turn for you, and the thread helper does the same.

**Junior:** Our nightly job uses the Message Batches API. Does it benefit?

**Senior:** Not from automatic resuming. That leaves out batches, token counting, and requests that set `thread` without the thread helper. In C# and Go the field is spelled `Thread`.

**Junior:** Then the interactive agent always gets a finished turn?

**Senior:** No, two cases remain. A turn that reaches your limit, or that has no token, is returned as it is. Any incomplete block sits in `incomplete_content`, and `content` may be empty, so check before reading from it.

**Junior:** And the second case?

**Senior:** A resuming request can fail. The call then gives you that error without a token, which means starting the turn over.